Two bots share a deployment at a podcast transcription company, one writing show notes and one tagging episodes. A developer wants the tagging bot to call the Claude API under a different machine identity, so she plans to swap the account ID in its environment and change nothing else.

That swap will not work under Workload Identity Federation (WIF), where a workload exchanges its identity provider's JWT for a short-lived Anthropic token. The federation rule named in the exchange determines which service account the token acts as. The `service_account_id` request field and the `ANTHROPIC_SERVICE_ACCOUNT_ID` variable that the Anthropic SDK reads are both optional, and neither selects the account. When set, the value must be the `svac_...` ID of the rule's own target service account.

For the tagging bot, she sets `ANTHROPIC_FEDERATION_RULE_ID` to a rule that targets the account she wants, then omits the account variable or matches it to that rule.